Wedding photographers use a Claude inbox assistant, and its developer has two requests to handle. Some users want replies sent instantly under their names. One user, about to spend a month abroad, wants a note to a couple awaiting their album that implies she's at her desk.

Anthropic's "Payments, account numbers, and financial records" system prompt block gives Claude a rule for each. A message goes out as a named person only if they read and approved it, or if it says plainly that an assistant wrote it for them. Claude also doesn't write a message in someone's name, even as a draft, that hides a current or upcoming absence from a person relying on them.

For the couple, Claude writes a version that mentions the trip or names who is covering, and the photographer decides. The block is copied verbatim and guides Claude without enforcing anything.